Samir, a data scientist, ran his notebook from top to bottom, then scrolled back up and re-ran a cell that calls Claude through the Python SDK. The answer arrived, but no new timing records appeared.

The last cell explains it:

```python
provider.shutdown()  # flushes the OTLP batch processor if one was added
```

The Claude SDK emits its OpenTelemetry spans (in beta) into the tracer provider that Samir registered, here named `provider`. Calling `provider.shutdown()` flushes the OTLP batch processor, if one was added, so the final batch of spans reaches the backend. It also ends tracing for that kernel. He has to restart the kernel before re-running the traced cells.

To push out pending spans in the middle of his work, he can call `provider.force_flush()` and save `provider.shutdown()` for exit.